Wei is a backend developer at a furniture retailer who has never called Claude from code. He needs to get set up on Google Cloud, send a first message, keep a conversation going over several exchanges, and get replies in a shape his program can parse.

These basics are the subject of "Accessing Claude with the API", the opening module of the Claude Academy course "Claude with Google Cloud's Vertex AI". Its lessons begin with accessing the API, Vertex AI setup and making a request. Multi-turn conversations, system prompts and temperature come next. The module then covers response streaming, controlling model output and structured data, and it closes with a quiz.

Wei can take the lessons in order. The Multi-turn conversations lesson matches his back-and-forth chat, and the Structured data lesson matches his parsing need.